Sana's inspection tool produces a chart image and a report document, and it occasionally crashes. She has been squeezing everything into one string and writing "FAILED" at the top when something breaks.

Her sessions use Managed Agents (beta) on the Claude API with a `self_hosted` environment, the only kind where the `user.tool_result` event is valid. That event, which the client sends with the result of an agent-toolset tool execution, accepts richer output. Its optional `content` array can hold four kinds of block: text (`BetaManagedAgentsTextBlock`), image (`BetaManagedAgentsImageBlock`), document (`BetaManagedAgentsDocumentBlock`) and search result (`BetaManagedAgentsSearchResultBlock`). Sana can return the chart as an image block and the report as a document block.

The event also has an optional `is_error` (boolean or null), which she uses for crashes, and an optional `session_thread_id` (string or null). `tool_use_id` identifies the `agent.tool_use` event being answered.